`terraform apply -replace` is one way to end up with an enabled Anthropic OpenTelemetry destination after the API has disabled one, but it carries a risk. It deletes the old destination first, so if the API refuses the new one, export stops. The Anthropic Terraform provider's documentation for `anthropic_beta_telemetry_destination` says to enable the destination again through the Console or the API, since Terraform does not change a destination's `state`.

```sh
terraform apply -replace
```